Before pitching an AI tool to her team, a finance operations lead, Priya, wants to know what kinds of jobs people most often delegate to it. For Claude Cowork, the product in which Claude carries out a handed-off task across a user's connected tools, Anthropic gave an answer in its July 7, 2026 announcement. The largest categories of usage were business operations and content creation, which together made up roughly half of all usage. Anthropic offered three examples: reconciling the quarter's spend and drafting the variance memo, turning a folder of contracts into a renewals tracker with the risks flagged, and building the next day's client deck from call transcripts and pipeline data. Priya can point her team to the first example, which matches their quarter-end routine.